**`cleanup()` in the Zoom plugin's Windows share capture example**

`cleanup()` tears down screen share capture in the Windows Meeting SDK example of the Zoom plugin in anthropics/knowledge-work-plugins. Its first step is `stopShareCapture()`. The share renderer pointer is then set to `nullptr` and is not deleted; a code comment explains that the renderer will be destroyed when unsubscribed. The renderer delegate and the share event listener are both deleted.

```cpp
void cleanup() {
    stopShareCapture();
    
    if (g_shareRenderer) {
        // Renderer will be destroyed when unsubscribed
        g_shareRenderer = nullptr;
    }
    
    delete g_shareDelegate;
    g_shareDelegate = nullptr;
    
    delete g_shareEventListener;
    g_shareEventListener = nullptr;
}
```